**Code review checklist wanted: what must be true for thinking in retained turns to survive Claude API compaction?**

Three conditions, all at once, for compaction in beta under `compact-2026-09-04`:

- **Model.** Every compaction request since the thinking block was produced ran on a model with preserved thinking, not merely the latest one.
- **History.** The kept turns (those after the compaction block) directly follow the summarized messages and are sent unchanged.
- **Configuration.** `system` and `tools` are the same on the requests that produced the thinking, on the compaction request, and on the requests that follow.

The third has one exception: a tool marked `defer_loading: true` that nothing has referenced. Meeting two of the three isn't enough. When one fails, the API still accepts the block, and the kept thinking fails on the first later request that sends it.